**Comparing memory versions without fetching their text**

Two versions of a memory can be compared by hash and byte size even under `view=basic`, where the Claude API's beta List Memory Versions endpoint leaves the UTF-8 `content` as `null`. The hash and size are populated in either view and go missing in two cases only: the version has been redacted (`redacted_at` is set) or its `operation` is `deleted`. Those two cases null out `content` as well. The hash, 64 lowercase hex characters of SHA-256, is in `content_sha256`, and the size is in `content_size_bytes`.